**`follow_tool_changes`: pseudo-code for MCP notification handling**

`follow_tool_changes` is Python pseudo-code that illustrates how an AI application handles tool-change notifications in the Model Context Protocol (MCP), version 2026-07-28. It opens a listen subscription for tool list changes and waits for events. On each event it lists the tools again, updates the application's registry, and notifies the LLM of the new capabilities only if a conversation is active.

```python
# Pseudo-code for AI application notification handling
async def follow_tool_changes(client):
    async with client.listen(tools_list_changed=True) as sub:
        async for _event in sub:
            tools_response = await client.list_tools()
            app.update_available_tools(client, tools_response.tools)
            if app.conversation.is_active():
                app.conversation.notify_llm_of_new_capabilities()
```

The names are illustrative; implementation details come from the language-specific MCP SDK.